A Zoom bot built on the Linux Meeting SDK can try to join before the person it represents has arrived. Because the bot enters "on behalf of" a user through that user's OBF token, it cannot get in until the owner is present. The partner-built Zoom plugin (anthropics/knowledge-work-plugins repository) advises in its Meeting SDK Bot (Linux) guide that the bot should try again rather than give up, as the owner may show up shortly. The error code for this situation is `MEETING_FAIL_OBF_OWNER_NOT_IN_MEETING`.